**`--append-system-prompt-file` together with `--append-system-prompt` in Claude Code**

`--append-system-prompt-file` and `--append-system-prompt` work in the same command in Claude Code v2.1.283 or later. This example appends a style guide from a file plus one more instruction:

```bash
claude -p --append-system-prompt-file ./style.md --append-system-prompt "Always reply in French" "Summarize README.md"
```

Claude gets the default system prompt first, then the contents of `style.md`, then a blank line, and finally `Always reply in French`. Reversing the two flags on the command line changes nothing, since the file's contents always precede the inline text.